While writing type definitions for a reporting client, a developer at a freight-quote tool guesses at labels like "slow" and "worldwide" for filtering Claude usage by response pace and processing location. Guessed labels won't match the valid ones.

The usage endpoint of the legacy Usage and Cost API, `/v1/organizations/usage_report/messages`, has short fixed lists. The `speeds[]` filter, which separates fast mode from regular traffic, accepts `standard` and `fast`. The `inference_geos[]` filter, which relates to data residency, accepts `global`, `us`, and `not_available`. That last value targets models released before February 2026 (prior to Claude Opus 4.6 and Claude Sonnet 4.6), which don't support the `inference_geo` request parameter. In a query string the filters look like `speeds[]=standard` or `inference_geos[]=global`. The endpoint serves Claude Console organizations; the beta Usage and Cost Analytics API is recommended for new integrations.